**Passwords and keys when you move Claude Desktop to a new computer**

A password typed into a chat, a key saved in a file, or a key passed in a local MCP server's arguments can become readable to other people when you move Claude Desktop data between computers in Claude for Government. Whoever holds the transfer file can open it and see those values along with the rest of its contents. The reason is that the export zip file isn't encrypted, so copy it only in a way your organization allows.